An exhausted credit balance, a context overflow or revoked auth can kill a Claude Code turn with no way to recover. Before version 2.1.234 a goal remained armed after such a failure. With that release, on August 17, 2026, the goal was cleared automatically and a notice told the user. The command whose behavior changed was `/goal`.